**Q: claude.ai labels one of our domain entries "Read-only", so I figured the Claude Tag API would return `read_only: true` for it and refuse my edits. Is that the same thing?**

No, the names overlap but the meanings don't. The **Read-only** label in claude.ai describes which methods an entry allows. The `read_only` field in the Claude Tag API (beta, Claude Enterprise organizations only) tells you whether the API can change the entry. It's `true` when the entry has a setting the API can't set, such as a condition or its own priority, and then an update or delete returns `400` with `domain_read_only`.

The field also has no connection to Claude Tag read-only mode. To know whether your edit is barred, check the entry's `read_only` value and ignore the label.